**Which field identifies the specific request that failed?**

*Dozens of goroutines call the Claude API, and when one fails I want its log line to name that exact request. Does the Go SDK expose an identifier?*

Yes, it's `RequestID`, a field on `*anthropic.Error`, the Go SDK's type for non-2xx responses. Unwrap the error with `errors.As`, and the ID sits next to the status:

```go
var apierr *anthropic.Error
if errors.As(err, &apierr) {
    // log apierr.StatusCode and apierr.RequestID
}
```

Claude API request IDs look like `req_011CSHoEeqs5C35K2UUqR7Fy`. Read the field only inside the true branch. A transport-level failure isn't an `*anthropic.Error`, so `errors.As` returns false for it and there is no `apierr.RequestID` to record.